**Protecting the checklist that a long build depends on**

A developer of a tide-prediction library worries about one outcome of leaving Claude on a multi-session job: a stubborn test might be rewritten or dropped, and the feature behind it would silently go missing.

The recommended setup begins by asking Claude to create tests before starting work and to track them in a structured format such as `tests.json`. This improves its long-term ability to iterate. The prompt then reminds Claude why the tests matter:

```text
It is unacceptable to remove or edit tests because this could lead to missing or buggy functionality.
```

A fresh context window starts without the earlier conversation, so the freeform notes file, `progress.txt`, can repeat the warning against removal:

```text
- Note: Do not remove tests as this could lead to missing functionality
```

A session told to review `progress.txt` meets that note as it begins.